ai-citation-evidence-scoring is a skill included in the Claude marketplace plugin SEO Toolkit & AI Visibility - Automations.app. Its listed purpose is to evaluate whether the citations observed in AI answers support actual claims. The listing gives two inputs for it: dated answer screenshots or transcripts, and the public sources that are referenced.